**How the AskUserQuestion HTML previews demo starts a run**

The AskUserQuestion HTML previews demo is a TypeScript Claude Agent SDK sample in which Claude acts as a branding assistant and asks questions through the `AskUserQuestion` tool. Its server-to-browser round trip opens with two steps. First, the browser sends the user's prompt to the Node.js server over WebSocket. Second, the server calls the SDK's `query()` function and starts streaming. The call lives in `server.ts`, which also maps the SDK's stream events to status updates for the client.